https://support.claude.com is the address of Anthropic support, which an organization can contact when it is unable to turn off the Compliance API. The organization's Anthropic account team is the alternative contact for the same problem. One known case is a Claude Console organization with Enterprise Frontier Safeguards, which can't disable the Compliance API itself because Safety Cases and Access Transparency need it.